The reusable context document is something learners build in the Claude Academy course "AI Fluency for pK–12 educators." It captures the educator's role, students and goals for use in future AI collaborations. In the first part of the course, "Introduction and AI Fluency framework," learners also articulate their values, goals and constraints, so that every later AI interaction starts from the right context.